**A half-cent gap between reported and enforced cost**

Up to half a cent, in either direction, can separate the cost shown for a Claude Managed Agents (beta) session from the cost that its budget is enforced on. The platform checks the spend cap against the exact list-price total with no rounding. What developers read on the session and in its events has been rounded to the nearest whole cent. That rounded value is the `list_cost` field.